**An on-demand compaction on a different model only changes the summary text, correct? The thinking in the turns we keep shouldn't care.**

It can care. In the Claude API, threshold compaction always writes its summary with the model named in the request. An on-demand compaction request (beta `compact-2026-09-04`, available on certain models and platforms) is allowed to name another supported model.

The catch concerns preserved thinking, the check that ties `thinking` blocks to the conversation that produced them. Thinking in kept turns remains valid only if every compaction request made since that thinking was produced ran on a model with preserved thinking. Those models are Claude Fable 5.2 and 5.1, Claude Mythos 5.2 and 5.1, Opus 5.5+, Sonnet 5.5+ and Claude Haiku 5.5. A single compaction on any other model breaks that condition.